During a hackathon, a team building a hiking-trail recommender sets its model to `claude-opus-5-6`, and every call comes back as a 403 whose message includes `requires data sharing`. Logging in again changes nothing.

On Claude Models on Google Cloud (Google managed), requests to Claude Opus 5.6 return this error until data sharing is turned on. Only projects approved to use the model with zero data retention are exempt. Data sharing is how a project meets the model's 30-day data retention requirement.

Before anyone flips it on to beat the clock, the team should know what it does: data sharing gives Anthropic access to your prompts to Claude Opus 5.6 and to its responses. If that is acceptable, turn it on. If you need zero data retention, leave data sharing off and contact your Google Cloud or Anthropic account team.